`/claude-api` is the skill that Claude is told to invoke first when a user asks it to set up or debug the Sentry triage Managed Agents quickstart. According to the quickstart's CLAUDE.md, the skill loads the full Managed Agents API reference: agents, sessions, environments, events, webhooks, deployments, vaults and memory stores. Claude is to treat that reference as its source of truth for any SDK call or resource file it edits and not guess field names. The next step is to read `./skill.md` and walk the user through its checklist in order.